`extraEnv` entries in `values.yaml` pass a forward proxy's address to a Claude Enterprise MCP tunnel installed with Helm. One entry goes to the setup component and one to the tunnel client:

```yaml
setup:
  extraEnv:
    - {name: HTTPS_PROXY, value: "http://proxy.example.corp:3128"}
tunnel:
  client:
    extraEnv:
      - {name: HTTPS_PROXY, value: "http://proxy.example.corp:3128"}
```

Merge these values into the file and reuse keys that already exist, such as `tunnel`. If Argo CD manages a running stack, turn off automated sync until you verify the result.